**On Build, I assumed moving from Claude Sonnet 4.6 to Claude Sonnet 5.6 would give us bigger token limits. What really changes?**

The request limit changes and the token limits don't. On the Claude API's Build tier, Sonnet 4.6 allows 5,000 requests per minute (RPM), as do Sonnet 5, Opus 5, Opus 4.x, and Haiku 4.5. Sonnet 5.6/5.5 allows 10,000 RPM, matching Opus 5.6/5.5 and Haiku 5.5. All of these have 5,000,000 input tokens per minute (ITPM) and 1,000,000 output tokens per minute (OTPM).

Claude Fable is where the token numbers differ. Fable 5.2 gets 10,000 RPM, 1,500,000 ITPM, and 300,000 OTPM on Build, and the Fable 5.1/Fable 5 group gets those same figures as its own set.